**Can I check my SAM template and try things locally before going to production? I believe the AWS Serverless plugin for Claude has something for this.**

It does. The AWS Serverless plugin in the Claude marketplace includes a skill named AWS Serverless Deployment, and both of your requests fall within it: it handles SAM template validation and container-based local testing. The same skill also handles infrastructure-as-code generation, so it can produce the infrastructure definitions in the first place, and it handles production deployment workflows when you're ready to release. A sample prompt from the listing is "Deploy my serverless app using SAM". SAM CLI must be installed and AWS CLI credentials must be in place for the plugin to be used.